**Best way to spread AI lessons across a big org, per DoorDash?**

Written artifacts. Andy Fang, DoorDash's co-founder and CTO, advised engineering leaders in his Office Hours interview with Boris Cherny to encourage people to write up and share what they learn. In his opinion, that is the most scalable way to distribute learnings. He added that the practice has a byproduct: an organization ends up with artifacts that agents can read. Fang gave the advice when Cherny asked what he would tell CTOs and leaders at other companies.